A game studio has just brought in two freelance developers to prototype character dialogue with Claude. The studio's head of engineering wants them working on that prototype and would like to set their permissions for that project specifically, apart from the studio's other Claude work.

In the Anthropic API Console, Workspaces make this possible. Anthropic introduced them on September 10, 2024 as separate environments for organizing resources within an organization, and user permissions can be assigned at the workspace level. According to Anthropic, this streamlines access control and improves account security. The head of engineering can create a Workspace for the dialogue prototype and assign the freelancers' permissions there, while permissions for the studio's other projects are assigned in their own Workspaces.